**Average spend per task on my research agent is known now. Is the average the right starting value for `task_budget.total`?**

Start higher than that. The recommended first value for a task budget, the beta Messages API allowance Claude paces an agentic loop against (header `task-budgets-2026-03-13`), is the 99th percentile (p99) of your measured per-task token spend. That is the level almost all of your sampled tasks stay under.

Treat p99 as a first setting. Run the agent with it, check how the behavior of your model, such as Claude Opus 5.6, changes, and move the budget up or down from there. Base the size on the real distribution of your task lengths, not on one fixed default, because a budget too small for the task can cause refusal-like behavior.